# How to set plugin options in Claude Code (2.1.285)

A Claude Code plugin can have options that need values. Version 2.1.285, released September 29, 2026, added ways to supply those values from the terminal and from the VS Code extension.

**See what is still unset.** The release added a subcommand that prints a plugin's options and marks the ones with no value:

```bash
claude plugin configure <plugin>
```

**Save values from a script.** With `--values-stdin`, the same subcommand reads new values from standard input and saves them:

```bash
claude plugin configure <plugin> --values-stdin
```

**Configure a bundled server during install.** A plugin may bundle an MCP (Model Context Protocol) server as an `.mcpb` file, and that server has settings of its own. The `--config` flag of `claude plugin install` gained a form that addresses them:

```bash
claude plugin install <plugin> --config <server>.<key>=<value>
```

A server configured this way starts without a trip to `/plugin` → Configure.

**Use the form in VS Code.** The Manage plugins dialog gained an options form. Installing a plugin that has options asks for the unset ones, and the gear on the plugin's row changes them later. The dialog also began asking for confirmation before it removes a marketplace or turns off a plugin that the project's shared `.claude/settings.json` turns on.

**Know what you can't check with `claude mcp get`.** For a stdio MCP server that a plugin provides, 2.1.285 changed `claude mcp get` to hide the command, the arguments and the environment values. The names of the variables remain visible, so the output shows which variables exist but not what they hold.